**A key policy that lists workspaces, and new workspaces**

A key policy that lists workspaces can only name workspaces that already exist. On Claude Platform on AWS, this means choosing a customer-managed encryption key (CMEK) with such a policy while you create a workspace will fail. Split the job into two steps:

1. Create the workspace without selecting the key.
2. Add the new workspace to the key policy.